**Templating federation profiles from a config tool. Which keys are nested and which are top-level?**

A Workload Identity Federation profile nests four keys inside `authentication`: `type` (set to `"oidc_federation"`), `federation_rule_id`, `service_account_id` and `identity_token`. Four others sit at the top level, outside that object: `version`, `organization_id`, `workspace_id` and `base_url`.

```json
{
  "version": "1.0",
  "authentication": {
    "type": "oidc_federation",
    "federation_rule_id": "fdrl_...",
    "service_account_id": "svac_...",
    "identity_token": {
      "source": "file",
      "path": "/var/run/secrets/anthropic.com/token"
    }
  },
  "organization_id": "00000000-0000-0000-0000-000000000000",
  "workspace_id": "wrkspc_...",
  "base_url": "https://api.anthropic.com"
}
```

Rule IDs begin with `fdrl_` and service account IDs with `svac_`. Here `identity_token` points to a file holding the JWT from your identity provider. Save the result as `<config_dir>/configs/<profile>.json`, where the Claude SDK and the `ant` CLI read it.